**Q: A colleague said that after you unload all your background, doc-coauthoring gives you a numbered list of follow-ups and you can reply in fragments. Is that how it goes?**

Your colleague has it right. Once you signal that your initial info dump is done, or after you've provided substantial context, Anthropic's doc-coauthoring skill (in the anthropics/skills GitHub repository) has Claude generate 5-10 numbered clarifying questions based on gaps in the context. Shorthand replies are welcome, and the skill gives this example: "1: yes, 2: see #channel, 3: no because backwards compat". You can also link to more docs, point to channels for Claude to read, or simply keep info-dumping, whichever is most efficient for you.